**Keeping a long chat in one language**

Consider a support chat that should stay in Italian through twenty turns, even when a customer pastes in an English error message. Claude would otherwise infer its reply language from the conversation, so a production application should name Italian explicitly. The instruction needs a location where it holds steady across every turn, and the most reliable such location is the system prompt.